A `grade` keyed by metric id is mandatory on `results.jsonl` rows once a `/claude-api build-eval` eval of a Claude app tracks two or more quality metrics. The runner fills in every declared id for every case:

```json
{"grade": {"precision": 1.0, "recall": 1.0, "specificity": 0.0}}
```

The report's adapter takes per-case scores from `grade` and from no other field. If several metrics are declared but `grade` is a bare bool or number, each metric column displays a dash for that case.